"Which preview flag do I turn on before uploading these?" asks a new hire at an architecture studio. She is building a tool that sends project briefs to Claude Platform and packages the studio's house conventions for reuse, and an old blog post told her that both steps needed opt-in headers.

That advice is outdated. The Claude Files API and Skills API are out of beta and need no beta header, so her requests to them go without one. The old values `files-api-2025-04-14` and `skills-2025-10-02` still work, but they bring back the old beta response shapes.

An exception applies if the tool later uses Claude Managed Agents, which is in beta. Filtering `files.list` by `scope_id` to list one session's files requires `managed-agents-2026-04-01`, which `client.beta.files` does not add. In the TypeScript SDK:

```typescript
client.beta.files.list({scope_id: session.id, betas: ["managed-agents-2026-04-01"]})
```